**A managed-servers switch that needs a list beside it**

One MCP switch in the Enterprise Admin Console's **Claude Code** JSON does nothing alone. Claude Code doesn't apply the following JSON, because no allowlist of servers comes with it:

```json
{ "allowManagedMcpServersOnly": true }
```

Pairing the switch with an `allowedMcpServers` list makes it take effect, and `true` is the value that counts. Other MCP keys honored from the same JSON expect lists: servers to allow go in `allowedMcpServers`, while `deniedMcpServers` and `disabledMcpjsonServers` each take a list of their own.